The page at https://www.anthropic.com/contact-sales is where partners reach the Anthropic sales team, and that team takes questions about branding compliance for Claude Managed Agents (beta). A partner can use it to ask whether a product name, a menu label or a visual element meets the branding guidelines, which cover how Claude may be referenced and ask that the product not appear to be Claude Code, Claude Cowork or another Anthropic product.